Asynchronous cells can be monitored by ordering them along "infection progression" markers instead of along time. That example illustrates a broader ideation prompt: dynamic processes are nearly always plotted against time, so a different, non-temporal coordinate might reveal new biology. In Anthropic's Bio-Research plugin, the scientific-problem-selection skill lists this prompt among its intuition pumps (structured questions for producing research ideas) as number 5, under the name "Pick a New Axis."